**Support reply: "My user's Slack agent lost access"**

*Question.* We use Claude Managed Agents (beta header `managed-agents-2026-04-01`) with the Python SDK. One customer's Slack token is stored in a vault as an `mcp_oauth` credential. Our webhook endpoint received `vault_credential.refresh_failed`. Should we retry?

*Reply.* Check first. That event means the platform could not refresh the credential, because the refresh token is invalid or because the OAuth server answered with an irrecoverable error. To learn more, validate the credential:

```python
validation = client.beta.vaults.credentials.mcp_oauth_validate(
    credential.id,
    vault_id=vault.id,
)
print(validation.status)  # "valid", "invalid", or "unknown"
```

The call returns a `vault_credential_validation` object. Suppose the relevant part reads:

```json
{
  "has_refresh_token": false,
  "status": "invalid",
  "mcp_probe": {
    "method": "initialize",
    "http_response": {
      "status_code": 401,
      "content_type": "application/json",
      "body": "{\"error\":\"invalid_token\"}",
      "body_truncated": false
    }
  },
  "refresh": {
    "status": "no_refresh_token",
    "http_response": null
  }
}
```

`mcp_probe` shows the MCP handshake step that failed. Here the `initialize` method got a 401, and `body_truncated: false` accompanies the error body. `refresh` describes the attempted refresh. In this example `has_refresh_token` is `false`, the refresh `status` is `no_refresh_token`, and its `http_response` is `null`.

Note that two fields are named `status`. The one inside `refresh` describes only the refresh attempt, while the top-level one tells you what to do. A top-level `invalid` says the grant is gone or the OAuth server refused the refresh with a 4xx. For that result, prompt your customer to authorize the connection again. Waiting and retrying is the action for `unknown`, which marks a transient error.